`sessions.update()` leaves the stored agent alone in Claude Managed Agents (beta). A session references an agent, a persisted and versioned object, by ID. When the method sets new `tools` or `mcp_servers` on an `idle` session, the result is a session-local override. The agent gains no new version from it, and nothing flows back to the agent object. The agent resource has a separate update endpoint of its own, `POST /v1/agents/{id}`.